After buying a smaller software firm, an engineering company finds that the newcomers sign in through a different login system than everyone else. The integration manager would prefer not to force a migration in the first month. Claude Enterprise centralized management, which gives a company's parent organization an admin console at admin.claude.com, lets the company connect more than one identity provider. Each provider has its own single sign-on and SCIM (directory sync) configuration. An acquired company can therefore keep its existing provider while joining the parent. If the manager later decides to consolidate, the same capability lets a team move to a new provider one domain at a time. Anthropic announced centralized management as generally available on November 5, 2026.